The deal-screening skill belongs to the private-equity vertical plugin in Anthropic's GitHub repository anthropics/financial-services, where it is defined in `plugins/vertical-plugins/private-equity/skills/deal-screening/SKILL.md`. It quickly screens inbound deal flow against a fund's investment criteria. The inputs are CIMs (confidential information memorandums), teasers and broker materials. From these it extracts key deal metrics, runs a pass/fail framework, and outputs a one-page screening memo. Like the other work product drafted by that repository's agents, the memo is meant for review by a qualified professional.